**A push that fails only for Claude**

Owen, an open-source maintainer, can push from his own terminal. When Claude runs `git push` over SSH in a Claude Desktop Code session, it fails:

```
Permission denied (publickey)
```

He is about to regenerate his key, but the sandbox may be responsible, even though the error doesn't name it. In Claude Desktop 18.57950.2 and later, sandboxed commands can't read saved SSH and cloud logins, such as the private keys in `~/.ssh`, in two cases. One is when Claude Code's own settings (his, a repository's, or managed settings) turn on the sandbox. The other is when Claude Code managed settings tighten it, for example with `sandbox.failIfUnavailable` set to `true`.

Where only Claude Desktop's own policy turns on the sandbox, sandboxed commands can still read these logins, unless `blockReadsOutsideWorkingDirectories`, which limits reads outside the working directories, hides them.